**`app:toggleTodos` in Claude Code**

`app:toggleTodos` is a Claude Code keybinding action that toggles the visibility of Claude's to-do checklist. Its default key is Ctrl+T, and it is available in the `Global` context, which applies everywhere in the app. The checklist is not the background-task view that the `/tasks` command provides.